**Changing the page size when listing project tag keys**

A page of project tag keys from the Claude Admin API uses a size of 20 items unless the request asks for another size. Any size from 1 to 1000 can be requested from List Project Tag Keys (beta, eligible Claude Enterprise organizations) through the optional query parameter `limit`. This example asks for 100 keys per page:

```bash
curl "https://api.anthropic.com/v1/organizations/apps/project_tag_keys?limit=100" \
    -H 'anthropic-version: 2026-10-21' \
    -H 'anthropic-beta: ce-project-tags-2026-10-09' \
    -H "Authorization: Bearer $ANTHROPIC_API_KEY"
```